Late on a Friday, Fatima, a site reliability engineer, sees Claude Code behave in a way she can't explain. Before spending her evening on it, she wants to know whether other people have run into the same thing, and whether she has misunderstood what the tool can do.

For the first question, known Claude Code issues can be checked in its GitHub repository at https://github.com/anthropics/claude-code. For the second, she can ask Claude directly about its capabilities and features.

Both options suit problems that the Claude Code troubleshooting guidance doesn't cover. If neither settles the matter, `/doctor` gives a setup checkup inside Claude Code, and `/feedback` reports the problem directly to Anthropic.